# Code review: a container job that runs Claude Code

The pull request adds this entry script. The container mounts the host's `.credentials.json`, and the team has moved to Claude Code 2.1.348 (December 15, 2026).

```bash
#!/bin/sh
# .credentials.json is mounted from the host
# Strict project rules are kept in MEMORY.md
claude --version
claude -p "Summarize the failing tests"
# TODO: sign out here as a cleanup step
```

**Comment on the TODO (blocking).** Please drop this idea. Version 2.1.348 changed what signing out does in a container that mounts `.credentials.json`: it signs out the host too and erases the host's saved plugin secrets. A cleanup step here would reach the developer's own machine.

**Comment on the `MEMORY.md` line (blocking).** That file belongs to auto memory. Since the same release, Claude has no longer been given `MEMORY.md` as instructions that it must follow exactly. Rules we consider strict need to move to `CLAUDE.md`.

**Comment on the `claude -p` line (suggestion).** If `~/.claude.json` is damaged, this command exits and the job produces nothing. The release added `CLAUDE_CODE_RESTORE_CONFIG_FROM_BACKUP` for that case. With the variable set in the job's environment, `claude -p` restores the file from the newest good backup instead of exiting.

**Comment on `claude --version` (keep).** It records the installed version in the log, which helps because all three points above date from 2.1.348.

**Verdict:** changes requested for the two blocking comments.